# Reply to a colleague: "Do we need new credentials or a telemetry pipeline?"

Hi Tomás,

You asked what it takes to add session transcripts to the job that already pulls chats, files, and projects from the Compliance API. It takes no new credentials.

The session endpoints use the same Compliance Access Key and the same scope, `read:compliance_user_data`, as the chat, file, and project endpoints. There is no setting to change and no client update, and listing sessions across the organization has no prerequisite. We qualify because we are a Claude Enterprise organization, the only kind that can use these endpoints.

Please don't substitute the Admin API key from the provisioning scripts. Keys of the form `sk-ant-admin01-...` are refused with 403 Forbidden, both by the local family (sessions on users' machines) and by the remote family (sessions in the cloud).

As for what comes back, each session is a single conversation with Claude in an app or agent such as Cowork or Claude Code. The transcript contains the user's prompts, the assistant's responses, and the tool calls together with their results. The endpoints are meant for compliance reviewers and support eDiscovery (electronic discovery) exports and data loss prevention (DLP) enforcement. Coverage of some products is still in beta.

On the telemetry question, OpenTelemetry-based alternatives do exist: Cowork's OpenTelemetry logging and Claude Code monitoring. They are available for those two products, and they push data to an OTLP collector that we would run ourselves. For retrieving session content, Anthropic recommends the Compliance API, where we query and export over HTTPS with the key we already hold. I suggest extending the current job.

Regards,
Ines